The deployment guide in the Claude for commerce repository on GitHub answers two setup questions for each runtime path of the blueprint's shopping and merchant agents. It shows where the path selects its platform, and it shows which model ID format the path expects. The paths are the Messages API, the Claude Agent SDK, and Claude Managed Agents. Claude for commerce is an open-source reference implementation that you fork and adapt, and the repository lives at https://github.com/anthropics/commerce-agents.